**Q: Two thinking errors show up on our dashboard and they seem to contradict each other. One says to use adaptive, the other says adaptive isn't supported. Which is right?**

Both are, because they come from different Claude models. This Claude API error means extended thinking (`thinking: {"type": "enabled"}`) was requested on a Claude 4.7 or later model:

```text
"thinking.type.enabled" is not supported for this model. Use "thinking.type.adaptive" and "output_config.effort" to control thinking behavior.
```

This one means `thinking: {"type": "adaptive"}` reached a model that supports only extended thinking, which covers Claude 4.5 and earlier:

```text
adaptive thinking is not supported on this model
```

Each is a 400 `invalid_request_error`. Send adaptive thinking for the first. For the second, send `thinking: {"type": "enabled", "budget_tokens": N}`.